**Q: I'm signed in with `ant auth login`, so can Anthropic's Terraform provider work out my organization without me configuring it?**

**A:** You still have to configure it. On the Claude API, the Anthropic Terraform provider (`anthropics/anthropic`, in beta) requires `organization_id`, and the provider block is the only thing that sets it. Pass it in through a declared variable:

```hcl
variable "organization_id" {
  type = string
}

provider "anthropic" {
  organization_id = var.organization_id
}
```

Supply the value with the `TF_VAR_organization_id` environment variable, for example. Your login does help you find it: `ant auth status` in the Anthropic CLI shows the ID once you've logged in. The same value, a UUID, appears on the Organization settings page of the Claude Console.